Deciding which type of extension suits a given use case is a step that a Wix developer working with Claude can leave to a plugin, because one of its skills makes that determination automatically. The same skill launches sub-agents to handle implementation and checks the outcome by validating it. This component is the orchestrator skill, part of the Wix plugin in the Claude marketplace.